# Long Runs and Token Spend in Claude Code

A dynamic workflow is a Claude Code capability, offered on Claude Enterprise plans, in which Claude carries a large engineering task from start to finish inside one session. Migrations, audits and codebase-wide bug hunts are typical examples. One run can last for hours and consume more tokens than an ordinary session. The feature becomes available on June 8, 2026, and on that date it is switched on by default for the entire Enterprise organization, so administrators should settle who gets access beforehand.

Three controls exist. On Enterprise plans with custom roles, the dynamic workflows capability can be granted or restricted per group, but this touches only members whose role is set to "Custom." For an organization-wide block that holds both before and after June 8, an administrator adds `"disableWorkflows": true` to `managed-settings.json`. After June 8, an owner can also open Organization settings > Claude Code and toggle Workflows off for everyone. Managed settings and custom role permissions are compared user by user, and the stricter one wins: if either disables workflows for someone, that person has no access.

Automated jobs such as security reviews raise a related cost question with different tools. Moving such a job from Opus to Sonnet saves money, and the model is chosen with this option:

```
claude --model <alias|name>
```

In the Claude Console, teams can watch usage on the dashboard, set appropriate rate limits, and view spend per API key. Workspaces let an organization set more granular spend limits for different groups of users.